**Q: On my MCP server I check that the token's scope list literally contains the scope a tool requires. An exact string match is enough, right?**

Not when one of your scopes implies another. The Model Context Protocol (MCP) authorization specification, version 2026-07-28, says that servers MUST account for scope hierarchies when deciding whether an access token is sufficient for an operation. A scope hierarchy is an arrangement in which a broader scope implies narrower ones.

Suppose an operation needs `files:write` and the token carries a broader scope that implies `files:write` without listing it. A literal match would reject that token even though it is sufficient. Make your check consider what each granted scope implies. The requirement is a MUST for protected MCP servers that follow the specification, which defines authorization for HTTP-based transports.